**Decision Guide: Does the Clarivate IPOne CompuMark Trademark MCP Server Fit Your Work?**

The Clarivate IPOne CompuMark Trademark MCP server (MCP is the Model Context Protocol) is described in the Claude marketplace listing for the Clarivate IPOne CompuMark Trademarks plugin. The four questions below compare a team's needs with what that listing claims.

**1. What kind of workflow do you run?** The listing names three for which it calls the server a strong fit: brand clearance, watch support, and trademark research.

**2. How widely do you need to look?** If the work spans many territories, the relevant claims are that the server operates across global trademark registers and offers broad jurisdiction coverage. The listing's stated aim is faster searching, reviewing, and validating of trademarks for teams.

**3. What do you search by?** Check your starting point against the six search options that the listing describes as flexible:

- mark names
- phonetic variations
- applicants
- classes
- goods and services
- filing details

A team that starts from an applicant, or from names that sound alike, will find those cases on the list.

**4. What do you need once results come back?** The listing says users can quickly gauge how many results there are, pull the details of a record, read the goods text, and open full-text records. These four abilities are the grounds it gives for the fit with clearance, watch, and research work.

Each point above is the listing's own description of the server.